**The agent loop in the Claude API cost optimization notebook**

The agent loop in the Claude Cookbook's cost optimization notebook (August 9, 2026) runs up to 6 turns with Anthropic's Python SDK. Each turn appends the assistant content, collects `tool_use` blocks, and stops on a terminal tool or no tool calls. Otherwise it returns one `tool_result` per call. `TERMINAL` maps terminal tool names to verdicts, `execute_tool` runs a tool, and `SONNET` is the Sonnet model ID.

```python
verdict = None
for turns in range(1, 7):
    r = client.beta.messages.create(
        model=SONNET, max_tokens=4096, tools=TOOLS, messages=messages
    )
    messages.append({"role": "assistant", "content": r.content})
    calls = [b for b in r.content if b.type == "tool_use"]
    for tu in calls:
        if tu.name in TERMINAL:
            verdict = TERMINAL[tu.name]
    if verdict or not calls:
        break
    messages.append({
        "role": "user",
        "content": [
            {
                "type": "tool_result",
                "tool_use_id": tu.id,
                "content": execute_tool(tu.name, tu.input),
            }
            for tu in calls
        ],
    })
```